**Q: A friend at another company gets asked by Claude Code whether Anthropic can look at their session transcript. I've never seen that question at work. Why might that be?**

The question you mean is the transcript-share follow-up, "Can Anthropic look at your session transcript to help us improve Claude Code?", which may appear after the session rating prompt. It never appears in three situations:

- Your organization has zero data retention (ZDR), which is available to qualified accounts for Claude Code on Claude for Enterprise.
- Product feedback is disabled by organization policy.
- `CLAUDE_CODE_DISABLE_NONESSENTIAL_TRAFFIC` is set.

Any one of these is enough to suppress it. The follow-up also stops appearing in future sessions for a user who has answered it with **Don't ask again**.